`sessions.update()` covers two parts of an agent's configuration on a Claude Managed Agents session that already exists: `agent.tools` and `agent.mcp_servers`, the list of MCP (Model Context Protocol) servers. It replaces them only while the session is `idle`. The result is a session-local override, so the agent object keeps its own definition. `vault_ids`, the list of credential stores attached to the session, is outside its reach because that field is create-only.